Experienced developers with some prior exposure to prompt engineering are the readers Anthropic had in mind for one of the five courses in its GitHub repository anthropics/courses. The fit is closest for those who have finished Anthropic's "Prompt engineering interactive tutorial", the step-by-step guide to key prompting techniques. The course designed for these developers is called "Real world prompting".